A technical writer who helps maintain a collection of example code has a stack of contributed notebooks and scripts to check, and she wants a repeatable way to ask Claude to look them over. Anthropic's GitHub repository anthropics/claude-cookbooks, which provides code and guides for developers building with Claude, contains a command for this job. It lives in the file `.claude/commands/notebook-review.md`, and the metadata block at the top of the file describes it this way:

```yaml
description: Comprehensive review of Jupyter notebooks and Python scripts
```

The body of the file names the method: "Review the specified Jupyter notebooks and Python scripts using the Notebook review skill." The command therefore covers both file types she handles, Jupyter notebooks and Python scripts, and it directs Claude to apply the Notebook review skill to the files that are specified.